**I manage a Google Cloud project that runs Claude on Google Cloud's Agent Platform, and I want to swap the storage bucket for just one region through the Claude API. My understanding is that I can leave the other regions out of the request and they won't be touched. Have I got that right?**

Yes. The endpoint for this is "Update Google-Managed Project Data Controls" in the Claude API's beta Organization API:

```
POST /v1/organizations/providers/google/projects/{project_number}/data_controls
```

It turns a data control on or off, or changes the encryption key or storage bucket set for a region. Any controls and regions that you leave out stay as they are, so a request covering only the one region leaves the others with their current settings.